**Building the financial quadrant in fsi-strip-profile**

In its PptxGenJS example for the bottom-left quadrant of a 4:3 company profile slide, the fsi-strip-profile skill (investment-banking plugin, Anthropic's anthropics/financial-services repository) adds the header before the table. The header is a brand-colored accent bar, a thin rectangle at x 0.3 and y 3.7, beside the bold 14pt Arial title "Key Financials & Valuation". The `slide.addTable()` table follows underneath at `x: 0.45, y: 4.1, w: 4.3, h: 3.0`.

```javascript
slide.addShape(pptx.shapes.RECTANGLE, {
  x: 0.3, y: 3.7, w: 0.08, h: 0.25, fill: { color: 'E31937' }
});
slide.addText('Key Financials & Valuation', {
  x: 0.45, y: 3.7, w: 4.5, h: 0.3, fontSize: 14, bold: true, fontFace: 'Arial'
});
```